**The `401` with a `resource_metadata` pointer**

A `401` response carrying a `resource_metadata` pointer is how a remote MCP server starts Claude's OAuth discovery. The server sends it in answer to unauthenticated requests, and the `WWW-Authenticate` header points at the protected resource metadata, the document that names the authorization server:

```http
HTTP/1.1 401 Unauthorized
WWW-Authenticate: Bearer resource_metadata="https://mcp.example.com/.well-known/oauth-protected-resource"
```

The status code matters as much as the header. Claude does not honor `WWW-Authenticate` on a `200` response, so `401` is required.